Inference hooks configuration includes two choices: what to check and how failures are handled. On the first, **Check prompts and tool calls** is on by default, while **Validate tool calls** and **Check files** (file checks are in beta) control the `tool_call` and `file` events. Configuration also lets a Claude Enterprise organization set up and test its AI security server, the HTTPS service that returns allow or deny verdicts, and enforce those verdicts. It requires the `organization:manage` permission in claude.ai, held only by the Owner and Primary owner roles.